Before Claude Code v2.1.196, asking agent view to skip permissions could have no visible effect, because `--dangerously-skip-permissions` passed to `claude agents` was silently dropped. From v2.1.196 on, that flag brought up the bypass disclaimer. Agent view is the research-preview screen for managing background sessions. A separate flag, `--allow-dangerously-skip-permissions`, became valid for `claude agents` earlier, in v2.1.143, the release that also introduced the `worktree.bgIsolation` setting.